Answering a data question at Block no longer had to mean waiting for a data scientist, Anthropic's case study reports, because someone without SQL knowledge could solve the problem alone. The query is generated by the model, submitted to the data endpoint, and returned as insights for product teams and non-technical staff. This happens inside codename goose, Block's open source agent, which at the time drew on Claude 3.5 Sonnet and Claude 3.7 Sonnet through Databricks.